Helen manages a dental office and talks with Claude Duet, a proactive agent, about staffing, supplies and scheduling. Lately the office renovation has taken over the conversation, and she scrolls past paint and contractor messages to find anything else. She has considered moving the renovation elsewhere but dreads explaining the background again.

Claude Duet has a feature for this: when one topic starts to fill the main thread, Helen can start a channel for that topic. A channel is a separate thread with the same memory. She starts one for the renovation and continues that discussion there, where Claude Duet works from the same memory it has in her main thread. The main thread stays available for her other work.